For back-pay calculations, the wage-hour-qa skill (employment-legal plugin, Anthropic's claude-for-legal repository) tells Claude to ask before computing whenever one of four inputs is missing. They are the bonus breakdown, whether straight time was paid for the overtime hours, the willfulness posture (whether the violation is treated as willful), and the state jurisdiction. The skill explains the rule in one line: "A confident wrong number is the worst output this skill can produce."